Priya maintains an inventory of third-party code inside the libraries her team depends on. While listing what ships within the Anthropic SDK for TypeScript, she finds a small folder for reading incomplete JSON and wants to know whether it was written from scratch or copied in from somewhere else.

It was copied in. The SDK, published on npm as `@anthropic-ai/sdk`, keeps its partial JSON parser in `src/_vendor/partial-json-parser`. Vendored means that the code was brought into the repository from another package. This one came from the npm package `partial-json-parser` (https://www.npmjs.com/package/partial-json-parser) and was updated to use TypeScript.

For her inventory, Priya records one more detail: the copy is not identical to the original. It carries local changes to `parser.ts`, so a comparison with the npm package should expect differences in that file as well as the move to TypeScript.